**Brand Voice: an overview of Tribe AI's plugin for Claude Cowork**

Brand Voice is a plugin for Claude Cowork made by Tribe AI (tribe.ai), which built it as a Cowork launch partner. A plugin bundles skills, connectors, slash commands and sub-agents for a specific job function, and this one concerns how a company sounds in writing. Its files are in the `partner-built/brand-voice` folder of Anthropic's GitHub repository anthropics/knowledge-work-plugins.

The plugin's README says that it "transforms scattered brand materials into enforceable AI guardrails." By that account, the plugin searches Confluence, Google Drive, Box, SharePoint, Slack, Gong and Granola to discover how a company actually communicates. It then creates LLM-ready brand guidelines and validates AI-generated content against them.

Three features carry out this work, and each has a slash command of its own:

| Feature | Slash command |
|---|---|
| Brand Discovery | `/brand-voice:discover-brand` |
| Guideline Generation | `/brand-voice:generate-guidelines` |
| Brand Voice Enforcement | `/brand-voice:enforce-voice` |

To reach a company's materials, Brand Voice uses seven MCP connectors, which are the server connections set up in its `.mcp.json` file. They are Notion (`https://mcp.notion.com/mcp`), Atlassian (`https://mcp.atlassian.com/v1/mcp`), Box (`https://mcp.box.com`), Microsoft 365 (`https://microsoft365.mcp.claude.com/mcp`), Figma (`https://mcp.figma.com/mcp`), Gong (`https://mcp.gong.io/mcp`) and Granola (`https://mcp.granola.ai/mcp`).

The README also states a limit on scope. Brand Voice currently works at the individual level, and team-wide enforcement is described as coming soon.